**Q: The Zoom MCP scope names look similar to me. What does each of the search, meeting and recording ones let the agent do?**

The `zoom-mcp` skill in the partner-built Zoom plugin for Claude (anthropics/knowledge-work-plugins) describes these OAuth scopes for the main Zoom MCP server:

- `ai_companion:read:search` searches across Zoom Meeting, Zoom Chat and Zoom Doc, returning the most relevant results for the query.
- `meeting:read:search` searches and views meetings.
- `meeting:read:assets` views a meeting's assets.
- `cloud_recording:read:list_user_recordings` lists all cloud recordings for a user.
- `cloud_recording:read:content` reads recording content.

The two search scopes differ in reach: the first spans meetings, chat and docs, while the second covers meetings. The two recording scopes split listing recordings from reading what is in them.